No per-install or per-update acceptance prompt appears in Claude Code for a header-generating command that belongs to a whole marketplace. The reason is where it lives: in a settings file such as one with an `extraKnownMarketplaces` entry, outside the published `marketplace.json` catalog. Which file it is (user, project, `--settings`, managed, or server-managed settings) sets the conditions for running it. This describes a `headersHelper` placed on the marketplace's `url` source.